**I'm new to the Message Batches API and writing error handling for batch creation. Is there a specific code I should expect with a 403?**

Yes, there is one. The Create a Message Batch endpoint on the Claude API, `POST /v1/messages/batches`, can respond with HTTP status 403 and the error code `linked_billing_required`. You'll find that string in the response body at `error.details.error_code`. Among this endpoint's specific codes, it's the only one paired with 403; the others come with 400 or 429. Match on the code itself when you handle it, because the endpoint can also return the general HTTP errors that any API method can return.